What should a developer use when each end user of an agent-backed application has separate credentials? In Claude Managed Agents (beta), per-user credentials are registered at the time sessions are created, and the authentication feature that covers this is called vaults. It is distinct from the session event stream, which carries events to and from a running session, and from adding files, which puts uploads in the sandbox.